Tomás is setting up a recurring Claude task in his repository's GitHub workflows. He wants to approve ahead of time the tools Claude will use. Two examples he copied from coworkers spell the option differently, and he suspects one has a typo.

Neither spelling is a mistake. In the Claude Code GitHub Action, which runs Claude Code inside GitHub Actions workflows, the `--allowedTools` argument takes a comma-separated list of tools to pre-approve, and `--allowed-tools` is an alias that works too. Either form goes inside `claude_args`, the input under `with:` in the `anthropics/claude-code-action` step that passes CLI arguments to Claude Code. Tomás writes the flag and follows it with his tool names, separated by commas. It can sit in the same string as other arguments, such as `--model claude-sonnet-5`.